**`ccr_agent_proxy_credential_rotated`**

`ccr_agent_proxy_credential_rotated` is the Activity Feed event for a Claude Tag Bundle credential whose secret is replaced outside the Claude Tag API. It holds two IDs. `previous_credential_id` is the credential's `id` before the change, and `credential_id` is its `id` afterward. An auditor who knows the earlier ID can use this event to find the credential's new one.